**Can I edit an existing key to clear this Claude Compliance API error, or wait for it to pass?**

```text
Missing required scopes. Got: ['read:compliance_org_settings'] Needed one of: ['read:compliance_org_data', 'read:org_audit']
```

Neither will work. A Compliance Access Key holding only the retired `read:compliance_org_settings` scope gets this 403 on every call to `GET /v1/compliance/organizations/{organization_id}/settings`, and its scopes are immutable after creation. Replace it in this order:

1. Create a Compliance Access Key with `read:compliance_org_data` selected.
2. Update the integration to send the new key.
3. Delete the old key.

Any key of yours that already carries `read:compliance_org_data` needs no change, since the retirement does not affect it.